**Q: I just started using Claude Code and can't remember any of the command names. Is there a way to see them without leaving my session?**

Type `/` at the start of your message. Claude Code opens a menu of the commands available to you, and each letter you add after the slash filters the list further. If you remember only a piece of a name, type that piece and watch what remains.

Position matters here: Claude Code recognizes a command only when it comes first in the message, and whatever text follows the command name becomes its arguments. The menu also isn't a complete inventory. Most commands that you can't use are left out, and a few available ones stay hidden by design until you type their full name.